**What a small business receives from a month-end close with Claude**

A spreadsheet and a short printable overview are the two outputs of a month-end close run through Anthropic's small-business plugin. The spreadsheet is an xlsx workbook, and the overview is a one-page PDF summary. Together the pair is called the close packet. Its definition comes from the Close Packet Format Reference, part of the plugin's month-end-prep skill in the anthropics/knowledge-work-plugins repository on GitHub.